Comparing the platform lists for per-message effort, the beta Messages API feature for changing effort mid-conversation, leaves a single common model. Amazon Bedrock supports just three models, and two of them, Claude Fable 5.1 and Claude Mythos 5.1, are missing from Microsoft Foundry (hosted on Azure). The third also appears on the Claude API, Google Cloud (Anthropic managed and Google managed), both Microsoft Foundry hostings, Amazon Bedrock (`bedrock-runtime`) and Claude Platform on AWS. That model is Claude Opus 5.5.